`vertex.NewClient` was added to the Vertex part of the Anthropic Go SDK in version 2.25.0, released on 2026-12-18, and its purpose is smaller binaries. It followed an earlier size improvement in the client: version 2.23.0 (2026-12-16) had reduced the SDK's binary size overhead by 59% in basic programs.